**Keeping other applications' roles out of gateway groups**

A token that carries one entry per application can hold roles that have nothing to do with the Claude apps gateway. To stop those roles from counting as groups, pick the right entry by an ID that the identity provider assigns, not by its display name. The filter belongs in `oidc.groups_jsonpath` in `gateway.yaml` (v2.1.331 or later on every replica):

```yaml
oidc:
  groups_jsonpath: $.user_authorization[?@.resource_id=='<id>'].permissions[*].name
```

Here the group names come from the entry with `resource_id` equal to `<id>`. Swap in your provider's own field names and ID.